A working group Lead in the Model Context Protocol (MCP) project triages the Specification Enhancement Proposals (SEPs) that fall within the group's scope. When a SEP does not fit the roadmap, the Lead closes it and must give written rationale on the pull request. The closure is open to challenge: the SEP's author may appeal to the Core Maintainers.